`BetaConnectorRBACRole` is an object type in the Claude API's beta organization connectors reference, where it appears under the heading Beta Connector RBAC Role. Each such object represents one of the organization's RBAC (role-based access control) Roles together with what that role grants for the connector. It is documented alongside the List Connector RBAC Roles endpoint, `GET /v1/organizations/connectors/{connector_id}/rbac_roles`.